# Decision Guide: When to Have Claude Generate Test Inputs

This guide draws on the Claude Cookbook notebook on synthetic test data for prompt templates (August 16, 2024), a Python notebook that calls the Claude API with the model `claude-sonnet-5-5`. A prompt template is a prompt whose placeholders, called variables, are filled in later.

**Do you have real values to test with?** If you do and you may use them, substitute them into the template. Having Claude make up values is the notebook's suggestion for two other situations: you have no real-life values at all, or privacy reasons bar you from testing on the ones you have.

**What do you want from the generated cases?** There are two benefits to choose from, and one batch of cases can serve both.

- Choose prompt evaluation when you want to see how Claude performs on realistic examples.
- Choose prompt improvement when you want multishot examples, which are input/output pairs supplied to Claude as demonstrations. The notebook describes examples as perhaps the best way to improve Claude's performance. Generated inputs take you partway there, since realistic inputs are half the battle in getting ideal input/output pairs.

**Can you supply any example values for the variables?** Your answer selects which of the notebook's two data-generation prompt templates applies.

| Your situation | Data-generation template |
|---|---|
| You have already provided example variable values | The template formatted for user-provided examples |
| You have provided no examples | The template that does not assume any |